**Automating description optimization for Agent Skills**

An author who prefers not to tune an Agent Skill's `description` by hand can have the whole loop automated. That covers dividing the eval queries into sets, measuring in parallel how often each query triggers the skill, and getting improved wording proposed using Claude, with a live HTML report showing the run as it happens. The Skill that does this is `skill-creator`, found at https://github.com/anthropics/skills/tree/main/skills/skill-creator.